**Where are the points of no return when moving self-hosted Claude Managed Agents sandboxes on GKE from Agent Sandbox `v1alpha1` to `v1beta1`? I want sign-off before each one.**

Two actions carry warnings. The first is the cluster upgrade. GKE can't return to 1.35, and rolling self-hosted Claude Managed Agents back to release 0.16.0 or earlier requires 1.35, so leaving that version removes the rollback.

The second is patching `storedVersions`, the status field on each Agent Sandbox custom resource definition (CRD) that records which API versions are stored. Set it to `v1beta1` only after every object has been re-stored as `v1beta1`. Kubernetes doesn't check that you finished that work, and once `v1alpha1` is gone, you can't read or delete an object that you missed.